Marta, a data analyst on a Pro plan, spent the morning using Claude Code on a reporting script. In the afternoon she reopens a very long conversation that she last touched a week ago, and a dialog shows her a usage estimate. It looks low to her, given how much she has already done today.

This is Claude Code's "Resume this conversation?" dialog, and its estimate is not a running total. It is the share of her 5-hour usage limit that the saved conversation alone would use. Whatever she has already used is not counted. To judge whether she has room, Marta treats the estimate as an amount on top of what she has already spent within that limit. She then picks **Resume** if her next task needs the saved conversation, or **Start a new conversation** if it doesn't.